After a plain `cargo add anthropic`, a Rust project already has an HTTP client with TLS, log forwarding and the Managed Agents methods on `client.beta()`, with no feature flags chosen. The TLS comes from rustls with the aws-lc-rs crypto provider, under the feature `rustls`, which also enables `reqwest`. The forwarding sends events to the `log` crate when the program has installed no `tracing` subscriber, under the feature `log`. The Managed Agents methods come from `managed-agents`. These three make up the default feature set of Anthropic's Rust SDK for the Claude API, currently a public beta.